A score-selected train slice is a train set hand-picked from an eval's worst-scoring baseline cases. It harms a hillclimb, the round-by-round improvement of a Claude API prompt or configuration, in two guaranteed ways. The analyzer, which studies train cases and proposes fixes, only ever meets pathological examples, so its fixes aim at the tail and not the population. Selection on low scores also brings regression to the mean, so the chosen cases "improve" on re-run purely by chance.